Three comparison plots and a one-sentence recommendation are the end product of a sweep in the "Picking the Right Model" workshop at Code with Claude. Getting there involves placing an eval, whichever one it is, in a grid of model, thinking and effort settings, then recording pass rate, cost and latency for every cell. The file that explains this procedure is `references/sweep.md` in the `eval-audit-and-sweep` skill.